**Getting a plugin to all colleagues when no administrator is involved**

A marketplace owner who has no help from the person controlling managed settings can still bring a Claude Code plugin to the whole company. The work then shifts to the users: everyone runs the add command for the marketplace (`/plugin marketplace add`) and the install command for the plugin (`/plugin install`) on their own. The full version of a company-wide rollout has three roles, namely the owner, the users of Claude Code and an administrator of managed settings.